Gareth's MCP server crawls museum archives for hours at a time. He plans to send "40% done" ticks and log lines over the same stream on which clients listen for updates about a crawl.

The MCP Tasks Extension (SEP-2663, created 2026-04-27, Final) forbids that plan. A crawl that the server runs asynchronously is a task, and a client opens a `subscriptions/listen` stream to follow it. On that stream, `notifications/progress` and `notifications/message` notifications MUST NOT be sent for a task. Moving them elsewhere does not help, because these two notifications are not supported on tasks in general in that specification.

What Gareth's server MAY push is `notifications/tasks`, which carries the complete task object with its current status, such as `working` or `completed`. Clients can also read the status by polling `tasks/get`. SEP-2663 reflects the design as accepted, and the current MCP specification and its changelog hold the authoritative requirements.